To teach Claude Code a task such as reviewing pull requests, you write two parts in one markdown file. The body carries what Claude needs for the job, for example your review checklist or your formatting preferences. Above the body goes a YAML header, fenced by `---` lines, that names the skill and describes it:

```yaml
---
name: pr-review
description: Reviews pull requests for code quality. Use when reviewing PRs or checking code changes.
---
```

That header is the frontmatter, and the complete file is the skill's `SKILL.md`.